`settings-lax.json` is an example Claude Code settings file in the `examples/settings` folder of the anthropics/claude-code repository. According to the comparison table in the folder's README, it does two things: it disables the `--dangerously-skip-permissions` option and it blocks plugin marketplaces. No other restriction in that table is marked for it. Like the other examples there, it is a community-maintained snippet that may be unsupported or incorrect.